**Settings that seem to reset in every project**

Kwame, a freelance web developer, wanted his Claude Code configuration in a custom folder and set `CLAUDE_CONFIG_DIR` to `~/claude-work`. Now each client project behaves like a fresh setup, and a preference saved in one project is missing in the next.

The leading `~` is the cause. It isn't expanded in `CLAUDE_CONFIG_DIR`, so each project gets its own config folder instead of sharing one in his home directory. Claude Code 2.1.352 (December 17, 2026) added a warning at startup when the value starts with `~`, which makes the mistake visible as soon as a session opens.

He fixes it by writing the path out in full:

```
CLAUDE_CONFIG_DIR=/home/kwame/claude-work
```